Two tool calls in one Claude API response can be at different stages. One may be waiting on your code, as a client `tool_use` block does, while the other targets a tool that Claude runs internally and is still unfinished. You recognize the unfinished one by its shape: it is a `server_tool_use` block with no matching result block. Expect that result in a subsequent response, since the call is incomplete for now.